Six workflows to try, a working understanding of the product, and pointers for going deeper are what readers are told they will have on finishing one of Anthropic's guides. Its intended readers spend their days moving information between systems, and it names analysts, PMs, operators, researchers, marketers and recruiters among them. The document is the Claude Cowork product guide, which covers the version of Claude that runs multi-step tasks on a user's behalf.